An open-source maintainer, Henrik, has strict house rules for commit messages and pull requests. Claude Code's built-in guidance on commits competes with those rules. He also wants different attribution wording, and an old blog post told him to use `includeCoAuthoredBy`.

For the first problem, Claude Code offers `includeGitInstructions`, which can remove the built-in commit and PR instructions from Claude's context. The key can go in any settings file: user (`~/.claude/settings.json`), project (`.claude/settings.json`), local (`.claude/settings.local.json`), or managed. Henrik chooses the project file, since the house rules belong to this repository.

For the second problem, the blog post is out of date. `includeCoAuthoredBy` is deprecated. The current key for hiding or changing commit and PR attribution is `attribution`, so Henrik deletes the deprecated key and uses `attribution` in its place.